Engineering teams that want to build self-improving cloud software factories, meaning orchestrated agents that automate engineering work and get better over time, can find a product for that purpose in the Agentic Infrastructure category of the Claude Marketplace. Its listing describes the infrastructure it offers as open and flexible, and the product is marked "Powered by Claude". That partner product is Warp.